# Deciding whether Claude Code agent view fits your work

Agent view, opened with `claude agents`, is a Claude Code screen in research preview that manages background sessions, meaning full conversations that keep running without a terminal. Its interface and shortcuts may change. Four questions help decide whether to use it.

**Are the tasks independent, and can they proceed unwatched?** Agent view is meant for that situation. A flaky-test investigation, a bug fix and a pull request review can each become a row, and you step in only when a row asks for input or reports a result. State is visible at a glance, with no transcripts to scroll through.

**Where should the sessions run, and who should start them?** With agent view, sessions run on your own machine and you dispatch every one yourself. If you want Claude to start parallel sessions in the cloud and track them from a single conversation, use Projects instead.

**How many sessions do you plan to launch?** Each prompt entered in the agent view input creates a separate session that runs in parallel with the others. A second prompt is not a follow-up to the first. Every session draws on your subscription quota independently, so consider quota before dispatching many at once.

**Is the work already under way in an open session?** You can move that session in without starting over. Running `/bg` inside it backgrounds it, and pressing `←` on an empty prompt backgrounds it and opens agent view in one step. The session continues and shows up as a row next to the ones you dispatched. In a session with no messages yet, `/bg` asks you to send a message first, whereas `←` works immediately.